**Dual-era MCP client and legacy server over HTTP**

Dual-era clients in the Model Context Protocol (MCP) support modern revisions (`2026-07-28` and later, per-request `_meta`) as well as legacy revisions (`2025-11-25` and earlier, `initialize` handshake). Over HTTP, such a client works with a legacy server. It attempts a modern request, and the legacy server answers with a `4xx` status that lacks a recognized modern error body. The client falls back to `initialize`, and it may fall back further to the HTTP+SSE transport, which is deprecated.